The owner of a machine parts shop invoices customers in one currency and pays wages in another. Ahead of a call with her bank, she wants a single economic picture of those two currencies against each other, including what is coming up that might move them.

Two currencies quoted against each other form an FX (foreign exchange) pair, and the FXMacroData plugin for Claude has a command built around one:

```
/pair-brief
```

It gives a macro view of an FX pair and covers four things: the rate differential, the inflation gap, spot, and upcoming event risk. The first three describe how the two sides compare and where the exchange rate stands, and the fourth answers her question about what lies ahead. She can use `/pair-brief` after adding FXMacroData through its Claude marketplace page.